The owner of a furniture chain worries that if an AI helps people shop, the store will lose its direct tie to its customers. Visa spoke to that worry in its testimonial on Anthropic's commerce blueprint, a repository of reference shopping and merchant agents built on Claude. "Merchants are telling us they want more control over how AI engages their customers," Visa said, adding that trust must remain at the center of every transaction. Visa described its collaboration with Anthropic on the blueprint as bringing together "the intelligence of Claude with the trust, security, and global reach of the Visa network." In Visa's account, this lets merchants deliver better customer experiences while maintaining the relationships that drive their businesses forward. The statement appears in Anthropic's article "Building commerce agents with Claude."